Valid AWS credentials and a region are not enough to call Claude through Claude Platform on AWS, the service that Anthropic operates on AWS infrastructure. Each request must also be routed to your Claude workspace, and the client never picks one for you. The workspace ID fills that role. Ruby code can pass it as `workspace_id:` and PHP code as `workspaceId:` when constructing the client. Otherwise the client reads it from the environment variable `ANTHROPIC_AWS_WORKSPACE_ID`:

```ruby
client = Anthropic::AWSClient.new  # reads AWS_REGION and ANTHROPIC_AWS_WORKSPACE_ID
```